**Q: Static keys aren't allowed where I work. Does that rule out using Claude Desktop on 3P with the Claude API, or is there a way to hand the app a temporary credential?**

It doesn't rule it out. Claude Desktop on 3P supports a credential helper for places where static keys aren't permitted. A credential helper is an executable that fetches a short-lived credential at runtime. With `inferenceProvider` set to `anthropic`, set `inferenceCredentialHelper` to that executable.

In the in-app configuration window (**Developer > Configure Third-Party Inference…**), the equivalent step is to set **Credential kind** to **Helper script** and enter the helper's full path. Claude Console sign-in is another approach that needs no static key: users see **Sign in with Claude Console** on first launch when neither a key nor a helper is configured.